Inside `betaZodTool()`, each tool parameter is spelled out by chaining Zod methods within `z.object({...})`. `z.enum([...])` lists the allowed values, `.default(...)` sets the default, and `.describe(...)` supplies the description. The helper belongs to the Anthropic TypeScript SDK, requires Zod 3.25.0 or higher, and defines tools for the beta tool runner, which executes them when Claude calls them.

```typescript
inputSchema: z.object({
  location: z.string().describe("The city and state, e.g. San Francisco, CA"),
  unit: z.enum(["celsius", "fahrenheit"]).default("fahrenheit").describe("Temperature unit")
})
```